# Idle notices between Claude Code sessions

Cross-session messaging lets Claude pass text from one of your Claude Code sessions to another. The idle notice is a part of this feature built for waiting. Claude asks another of your sessions on the same machine to send back a single notice the next time that session goes idle or exits. A session counts as idle when it has finished a turn and has nothing queued. The typical use is a long task in another session that you would otherwise keep checking. Both sessions must run Claude Code v2.1.236 or later.

## Requesting a notice

You describe what you are waiting for in ordinary language:

```text
Tell me when the migration session finishes what it's working on
```

Claude then subscribes through the `notify_when_idle` input of its `SendMessage` tool, which you never call yourself. The subscription takes one of two forms:

- **On its own.** Claude Code registers the subscription without starting a turn in the watched session and without spending tokens there. If the watched session is already idle, the notice is sent right away.
- **Attached to a message** that Claude was sending anyway. Claude Code delivers the message first, and the notice follows later.

## What appears on screen

In the watched session, a line says that another process asked to be told when the session is next idle. In the asking session, the notice appears as a line that names the watched session. That line can also carry the time the watched turn finished and a one-line status from that turn. When the notice reaches an asking session that is itself idle, Claude Code starts a new turn with it.